**Troubleshooting: someone outside the organization can't open or use a Claude artifact**

These checks apply to artifacts from Claude Team and Enterprise organizations. The settings named below are in Organization settings > Artifacts.

**A public link worked last week and now fails.** See whether External sharing was turned off. That setting lets users share artifacts with anyone who has the link, and disabling it also disables links that were already handed out. They work again once it is turned back on. Artifacts that were allowed for external sharing one by one are not affected.

**A person invited by email lost access.** Look at Email invitations outside your organization. While it is off, people whom users had already invited are blocked. An accepted invitation is not deleted, so access returns when the setting is back on. A pending invitation keeps its clock running and expires 30 days after it was sent.

**Both settings are on, yet the artifact won't go outside.** Two kinds of artifact stay inside regardless: those that connect to other websites, and those containing an uploaded file that is still being checked or didn't pass the check. Being a doc, using connected apps, or asking Claude questions does not by itself hold an artifact back, since those can leave when the settings allow it.

**The link opens, but parts of the artifact do nothing.** This is expected behavior for link sharing. Connected apps and Claude features don't work for people who open the link from outside the organization, or for anyone who opens it without signing in.